**Only one workspace in our Enterprise Grid is paired with Claude Tag. I assume that means just people with Claude accounts in our organization can use it?**

No, the default is wider. Members of the paired workspace can use Claude in channels that belong to that workspace alone, whether or not they have a Claude account. Someone who also belongs to other workspaces in the Slack Enterprise Grid still counts as a member. People from unpaired workspaces can reach Claude too, in a channel shared with your paired workspace, under certain conditions that apply to such shared channels. All of them use Claude under your organization. If you want Claude Tag limited to people in your Claude organization, you have to restrict who can use Claude.